Gemini MCP, the Claude plugin for the Gemini digital-asset exchange, covers prediction markets as well as crypto market data. It gives Claude access to the exchange's prediction-market events and to the tradable contracts that belong to those events. Two of the tools in its claude.com marketplace listing serve this area: `gemini_list_prediction_events` and `gemini_get_prediction_event`.